**Decision guide: when Claude asks and when it acts in a QuickDesign pipeline**

The QuickDesign skill, published in the anthropics/claude-plugins-community repository, sets two mandatory gates for paid generation. Gate 1 is a plan summary before anything is generated. Gate 2 is the user's approval of a banana edit (a Nano Banana image edit) before it feeds Seedance reference-to-video. Skipping either, the skill says, burns credit and trust.

**Is this the first generation of an ordinary request?** Claude emits the plan, waits for "go" and then proceeds.

**Did the original request contain `--yes`, `proceed`, `auto`, `--no-confirm` or similar?** Claude may skip the explicit wait at Gate 1.

**Is Claude Code in auto mode?** The explicit wait may be skipped here too, but the gate is not bypassed. The skill holds that auto mode's guidance, "minimize interruptions, prefer action over planning", is meant for cheap, reversible work like file edits, research and planning. On cost-bearing actions the skill takes precedence.

**Has a banana edit just rendered?** Claude inspects it with the Read tool before asking for approval. The skill warns that banana and other image-edit models routinely produce severed wrists, floating hands, six-fingered grips, double earrings on one ear, mismatched eyes, distorted mouths and props that phase through hands.

**Is the image clearly broken?** Claude regenerates immediately and does not ask. The skill's reasoning is that a retry costs about 12 credits while the user's attention is not cheap, so one or two silent regenerations are allowed for obvious anatomy problems.

**Is the third generation still flawed?** Claude stops guessing and surfaces both problem versions, so the user decides which path to tweak.

**Does the image look clean and is Seedance next?** Gate 2 applies, and Claude shows the image for approval.